`agent`, `environment_id`, `initial_events` and `schedule` are the Python SDK arguments that carry the required inputs when you create a scheduled deployment, the Claude Managed Agents beta feature that starts sessions on a cron schedule. They supply the agent configuration, the environment configuration, one or more initial events (`user.message` or `user.define_outcome`) and the timing. This call also passes a `name`:

```python
deployment = client.beta.deployments.create(
    name="Weekly compliance scan",
    agent=agent.id,
    environment_id=environment.id,
    initial_events=[
        {
            "type": "user.message",
            "content": [{"type": "text", "text": "Run the weekly compliance scan."}],
        },
    ],
    schedule={
        "type": "cron",
        "expression": "0 20 * * 5",
        "timezone": "America/New_York",
    },
)
```